An investor relations associate wants to see which rounds a venture firm put money into, and the query returns nothing at all. One cause named by the S&P Global funding-digest skill, in the anthropics/financial-services repository, is the wrong `role` parameter. Funding queries can look at a company from either side of a deal. The value `company_investing_in_round_of_funding` gives the investor's perspective, while `company_raising_funds` gives the perspective of the company taking in capital. If an investor-perspective query returns empty, the skill tells Claude to verify that it used `company_investing_in_round_of_funding` and not `company_raising_funds`. The check also runs in reverse: an empty query about a company's own raises should be checked for `company_raising_funds`.